**Can I register a Jira webhook through the REST API using my email and API token?**

No, not on Jira Cloud. The endpoint `GET/POST/DELETE /rest/api/3/webhook` handles dynamic webhooks, which are the ones registered by OAuth2/Connect apps. It is not available to Basic-auth API tokens, the kind where you send `Authorization: Basic <base64(email:api_token)>`. The Jira Cloud endpoint reference in the jira-api skill, part of the jira plugin in Anthropic's claude-tag-plugins repository, says that people using such tokens should set up webhooks in the site admin UI instead. An app authenticated through OAuth2 or Connect can use the endpoint directly with GET, POST or DELETE.